**Q: I manage a team that mostly keeps old systems alive, and morale is sinking. Does Anthropic's Code Modernization Playbook connect maintenance work to burnout, as I suspect it does?**

Yes, it makes that connection directly. Anthropic's Code Modernization Playbook argues that the maintenance burden on developers creates a vicious cycle in which innovation becomes nearly impossible, because teams are constantly fighting fires rather than shipping new features. Burnout accelerates, it says, as talented engineers lose motivation working on outdated systems that offer little opportunity for professional growth or creative problem-solving. The playbook adds that the psychological impact reaches whole teams, producing a culture of resignation where "that's just how things work here" becomes the default response to systemic inefficiencies.